Amadeus Travel Builder, the Claude plugin made by Amadeus, includes six components: `activity-search`, `airline-code-lookup`, `airport-city-search`, `city-search`, `flight-search` and `nearest-airports`. Each one is for writing application code against the Amadeus Travel Builder APIs. Together they cover tours and activities, airline names, airport and city lookup, flight offers, and airports near a geographic coordinate.